# Telling which Claude span attributes hold conversation text

Before switching Claude API OpenTelemetry tracing to the Full content mode, you may want a list of the attributes that will carry what was sent to the model and what it returned. Full content is the mode in which spans include prompts and responses. You don't have to guess from attribute names. Open the OpenTelemetry span reference, which describes every span and its attributes, and look for entries bearing the tag Content.